`915198916910` is the `userIdentity.accountId` that AWS CloudTrail shows on the expected access-denied errors from Anthropic's checks of a customer-managed encryption key (CMEK), on Claude Platform and Claude Enterprise. The account ID isn't the whole match. An event counts as one of these expected errors when `requestParameters.encryptionContext.associatedData` is also `Y21lay12YWxpZGF0aW9u` and `resources.ARN` is also the key's ARN, in the form `arn:aws:kms:<REGION>:<AWS_ACCOUNT_ID>:key/<KEY_ID>`.